**Civic IQ: Government Sales Intelligence Inside Claude**

Civic IQ is a listing in the Claude marketplace, found at claude.com/marketplace/plugins/civic-iq. It offers sales intelligence for selling to US state and local government, and its summary names four kinds of information: open RFPs, pre-RFP meeting signals, agency contacts and vendor spend. An RFP, or request for proposals, is one form of solicitation, a published request from an agency that vendors respond to.

The intended users are companies that sell to state and local government in the United States. According to its listing, Civic IQ helps them find and win public-sector work from inside Claude. The user asks in plain language, and Civic IQ searches its government data.

Two of its searches cover different stages in the life of a project. Solicitation search reaches both open and past solicitations, namely RFPs, RFQs and bids. These can be filtered in five ways: by keyword, agency, state, agency type and status. Signal search looks at an earlier stage. A pre-RFP signal is a project that an agency discusses in a public council or board meeting, and the listing says such discussion comes "often months before a solicitation is published."

The listing also makes a claim about verification. It states that Civic IQ's results link to the source document, "so every answer can be checked."